Answering a call with `status: "running"` and sending the outcome later is not an option for every call in a Claude conversation. If Claude's own code issued the call, as happens in programmatic tool calling, that pattern is ruled out. It's also ruled out when the target is a server tool, an MCP connector tool, or `wait` itself. These four exclusions limit the Messages API feature named async tools, which covers custom tools defined in the request.